**Q: Never heard of `httpx2`, yet the Claude Python SDK pulls it in now. What is it, and must I change anything?**

It is a maintained, API-compatible fork of `httpx`, and Python SDK v1.0 (August 20, 2026) moved its HTTP layer onto it. What you change depends on your code. The `DefaultHttpxClient` helpers stayed the same, so code using them needed no edits for this move. Custom `http_client`, `Timeout`, and transport objects had to be built from `httpx2` instead of `httpx`. Applications relying on tracing or mocking libraries that patch `httpx` needed one call at startup:

```python
import httpx2

httpx2.alias_httpx()
```